**Where does `standardwebhooks` come from, and what do I return for a bad signature?**

*I'm copying the Python handler for a Claude Managed Agents self-hosted worker and don't recognize that import.*

The `anthropic[webhooks]` extra installs the `standardwebhooks` package. The handler imports it for one exception class, `WebhookVerificationError`, which it catches when signature verification fails. In that case it answers 401.

```python
try:
    event = client.beta.webhooks.unwrap(raw.decode(), headers=headers)
except standardwebhooks.WebhookVerificationError:
    return {"error": "signature verification failed"}, 401
```

Here `raw` is the request body as bytes and `headers` holds the request headers. The `unwrap` call both verifies the delivery and parses it into an event. Export `ANTHROPIC_WEBHOOK_SIGNING_KEY` on the handler host so that payloads can be verified. Managed Agents is a beta feature.